**Q: I'm new to Claude Tag. If I attach a Bundle to a brand-new Slack channel through the API, does that also set the channel up for me?**

It doesn't. The Attach Bundle endpoint in the beta Claude Tag API, `POST /v1/organizations/claude_tag/bundles/{bundle_id}/targets`, requires the Slack channel or workspace to be set up already, and attaching a Bundle never sets a channel up. Treat these as two separate steps and keep them in order: the channel or workspace is set up first, and the attach call comes after. Once the attach succeeds, you get back a Bundle Target, the object that records that the Bundle is attached to that channel or workspace.